**Getting a confirmation prompt while auto mode is on**

Amara runs Claude Code in auto mode, where a classifier decides tool calls, but she wants to confirm database migrations herself.

A `PreToolUse` hook, which runs before a tool call, can request that confirmation:

```json
{
  "hookSpecificOutput": {
    "hookEventName": "PreToolUse",
    "permissionDecision": "ask"
  }
}
```

In auto mode, `"ask"` normally sends the call to the permission prompt, and the classifier doesn't decide it.

Calls that Claude Code's own checks also flag take a different path. These include writes to protected paths and commands that ask to run outside the sandbox. The classifier can deny such a call before any prompt appears, so Amara may never be asked. If the classifier approves it, the call normally still goes to the prompt. `SubagentHandback`, the tool that delivers a subagent's report, is another exception: no prompt appears for it.